Before leaving his desk, Mateo pressed `Shift+Tab` in the terminal to put Claude Code into Plan. Now he follows the session on his phone and has been jotting the current mode in a note, unsure whether the app knows about changes made at the keyboard.

The note is unnecessary. In a Claude Code Remote Control session, which runs on the local machine while the web or mobile app steers it, the mode dropdown shows the permission mode that the local session is in, including one set from the terminal. It updates when the mode changes in either the app or the terminal. Bypass permissions is the exception that the dropdown doesn't show.

The same holds if Mateo hosts the session in the Claude desktop app or the VS Code extension, because those report permission mode changes to claude.ai as they happen, just as terminal-hosted sessions do.